**Limiting a Claude Code mod's drawing hook to one place**

Claude Code offers mods (plugins with JavaScript hook code) several places to draw, called render sites: panes, the band above the prompt, the spinner and others. An author who wants a `ui.render` hook to run for just one of them puts a filter object between the event name and the hook function in the call to `on`. For pane drawing only, that object is `{ component: 'Pane' }`, so the registration begins `on('ui.render', { component: 'Pane' }, ...)`. This second argument is known as a matcher.